**`--yes`, `--max-requests` and `--max-conversations` in `drop_block_probe.py`**

`--yes` is the flag that lets `drop_block_probe.py` send anything. This Python script replays captured Claude API conversations to find preserved-thinking breaks, which are history edits that invalidate thinking blocks on models such as Claude Fable 5.2. A bare invocation without the flag prints the plan and stops. Two other flags, `--max-requests` and `--max-conversations`, cap the size of a first run, which matters because replays against `/v1/messages` are billed.

```text
python3 shared/preserved-thinking-migration/drop_block_probe.py captures/ --yes --json probe.json
```